Every question sent to a museum's exhibit guide is supposed to trigger a lookup in the collection database, so the developer set each request to make Claude call a tool rather than answer freely. After pointing the app at Claude Fable 5.2 (`claude-fable-5-2`), those requests all come back as 400 errors.

The cause is forced tool use. The `tool_choice` parameter has two types that force a tool call, `any` and `tool`, and Claude Fable 5.2 rejects both of them with a 400 error. Swapping one forcing type for the other won't help, because they fail the same way. The developer needs to take `tool_choice` of type `any` or `tool` out of every request that targets Claude Fable 5.2. Anthropic's "Thinking and tool choice" guidance covers how the two interact.